Ahead of a pilot for a nurse triage assistant, a team lead suggests switching on HIPAA controls in the company's only Claude organization "just to try it", sending patient data right away, and reverting if something breaks.

Two properties of HIPAA readiness undo that plan. First, once it is enabled for an organization, the configuration is permanent, and an administrator can't disable it. Since enforcement is at the organization level, a company that also needs general-purpose Claude API access should use a separate organization for that work.

Second, the controls can take up to an hour to apply after the Business Associate Agreement is accepted in the Claude Console. The pilot schedule should allow for that wait between accepting the agreement and sending the first request containing protected health information.